HIPAA readiness eligibility and zero data retention eligibility for streaming tool input without buffering are stated for a specific endpoint on Claude Platform. The zero data retention status comes with a qualifier, namely that Covered Models are subject to restrictions, while the HIPAA status reads simply Eligible. The feature in question is fine-grained tool streaming, enabled with `eager_input_streaming` on a user-defined tool in a streaming request, and the single applicable endpoint listed for both statuses is `/v1/messages`.